**Q: I'm new to this. I assumed the single agent loop kit has its own built-in tool for writing skills and tracking their usage. Is that how it works?**

No. The single agent loop kit (GitHub repository anthropics/single-agent-loop-kit) turns subagents into skills that the main agent loads on demand, but it hands this work to two existing Claude Code commands. `/skill-creator` drafts and audits skills, and you install it like this:

```
/plugin install skill-creator@claude-plugins-official
```

The second command, `/skill-doctor`, shows what each skill costs and how often it is used. The kit does include a skill template in `skill/templates/`, but it does not rebuild what these two commands do.